# Runbook: periodic audit of a Claude Tag blocklist

**Scope.** Run this for each host that your organization blocks with a Claude Tag domain entry (an allow or block rule stored in a Bundle). The Claude Tag API used below is a beta for Claude Enterprise organizations, sent with the beta header `experimental-claude-tag-2026-10-21`.

**Why audit.** In Anthropic-hosted environments, Agent Proxy looks at channel Bundles (including those that a claude.ai rule applies in many channels), then workspace Bundles, then Slack-defaults Bundles that cover every workspace, then wider ones such as the organization's. The first level with a matching entry or credential settles the request, with a few exceptions. A match at a narrower level can therefore open a host that a wider Bundle blocks.

**Steps.**

1. List each Bundle's entries with `GET https://api.anthropic.com/v1/organizations/claude_tag/bundles/{bundle_id}/domains`. The list is paginated. Flag allow entries that match the host, and include wildcards such as `*` and `*.example.com`.
2. Note entries whose `read_only` is `true`. They can hold a priority that the API response doesn't show, so the level order may not predict their effect.
3. Review each Bundle's credentials, since a matching credential also lets a request through.
4. Open claude.ai and inspect every channel's own Bundle. The API can't read these, so a script will miss them.
5. Check every channel's environment. A block entry doesn't control Claude's fetch tool or plain HTTP requests. Those stay able to reach the host until the channel uses an environment that doesn't allow it.

**Output.** Record each exception with its Bundle or channel and the step that found it.